**I finished setting up our Claude Enterprise MCP tunnel with Docker Compose and the test call passed. Should I delete the tunnel as cleanup and make a fresh one for real use?**

Keep it. Remove a Claude Enterprise MCP tunnel only when you no longer need it, and a passed test doesn't meet that condition if your organization plans to use the connectors. Each custom connector's URL includes the tunnel domain, as in `https://docs.abc123.tunnel.anthropic.com/mcp`, so those connectors depend on this tunnel. The item to clean up early is different. If you chose the **Setup token** option for creating certificates, have an Owner revoke that token as soon as setup passes, since a running install and its renewals don't need it.